**Repeating a Claude Tag channel setup request**

A Slack channel can come to be set up for Claude Tag in three ways: in claude.ai, through Claude's first use in the channel, or by an API request. Whichever happened, asking the Claude API to set the channel up again gives back the channel that already exists, which is why the call may be sent more than once. The response includes the channel's identifier. The beta Organization endpoint concerned is Set Up Slack Channel:

```
POST /v1/organizations/claude_tag/slack_channels
```